Hana is planning to start an automated review for every failed build across a busy monorepo, and on heavy days that means about fifty starts in an hour. She intends to use a Claude Code routine, a saved prompt with repositories and connectors in Claude Code on the web, called through the experimental endpoint `POST https://api.anthropic.com/v1/claude_code/routines/{routine_id}/fire`.

Two hourly limits shape her plan. Each routine accepts up to 30 fires per hour, where a fire is one start of the routine. That allowance is shared across API fires, the **Run now** button in the web UI, and one-shot re-arms, so manual test runs count against the same 30. Each account can also make up to 100 API fires per hour across all its routines. Fifty starts exceed a single routine's limit, so Hana filters which failures trigger a run. As the API is experimental, these limits might change.